**Q: My script sorts all of `trajectory/scores.tsv` to find stuck cases for the next round of tuning our Claude app. It's only numbers, no transcripts, so that's safe, right?**

It leaks unless you filter first. `trajectory/scores.tsv` shows how each case has moved across the rounds of an eval hill-climbing loop, and when you use it to pick focus cases it must be filtered to **train rows only**. Feeding test-row movement back into a change proposal leaks the held-out signal, even if no test transcript is ever opened.

Keep only the rows whose case IDs are in `_state.json.train_ids` before sorting. The same rule covers the proposal itself: it must not reference test cases. The final result is the test-set delta versus the starting point, so the test split stays out of change proposals.